`client.checkSystemRequirements()` is the browser compatibility check in the Zoom Meeting SDK for Web, as shown in the Zoom plugin's Meeting SDK web reference. It returns an object with three properties. The `video` property shows whether video is supported, `audio` covers audio, and `screen` covers screen share.

```javascript
const compatibility = client.checkSystemRequirements();
console.log('Video supported:', compatibility.video);
console.log('Audio supported:', compatibility.audio);
console.log('Screen share supported:', compatibility.screen);
```